The Common Room watchlist skill checks a moved champion's new company in one of two ways. If the company is already in Common Room, it looks at the owner, segments, customer status and any open opportunity. Otherwise it finds the company in Common Room's Prospector data, querying `ProspectorCompany` with `groupWebsite` `eq` the domain from `currentCompany`. That query requests `description`, `employees`, `revenueRange`, `subIndustry`, `technologies` and `location`.